When an AI agent generates changes to a codebase, the engineers on the team still need to comprehend what the AI shipped. Semantic diffs, logic diagrams and visual walkthroughs are offered for this purpose by CodeRabbit, the code review platform that is powered by Claude and available through the Claude Marketplace.